Mei has two annoyances in her company's monorepo. Claude Code picks up written instructions from the mobile team's package, which she never edits. It also opens compiled bundles and copied-in third-party libraries while looking around. She has been typing "ignore those folders" at the start of each session.

These are separate problems, and Claude Code has a setting for each. The `claudeMdExcludes` setting excludes CLAUDE.md files, the instruction files that Claude loads into context, for packages a developer never works in. That removes the mobile team's conventions. `Read` deny rules, placed in `permissions.deny`, block Claude from opening build output, generated code, and vendored dependencies. That covers the bundles and libraries.

Mei can use both together, because the settings are independent and layer. Note that `claudeMdExcludes` is a static list, not a per-task switch, so it suits directories she permanently stays out of.